**Q: Someone told me file uploads need a 5-series model, and we run `claude-opus-4-7` and `claude-sonnet-4-6`. Are we shut out?**

No, the Claude Files API supports both. Here are the supported IDs in the Opus, Sonnet and Haiku families:

- **Opus:** `claude-opus-5-6`, `claude-opus-5-5`, `claude-opus-5`, `claude-opus-4-8`, `claude-opus-4-7`, `claude-opus-4-6`, `claude-opus-4-5-20251101`
- **Sonnet:** `claude-sonnet-5-6`, `claude-sonnet-5-5`, `claude-sonnet-5`, `claude-sonnet-4-6`
- **Haiku:** `claude-haiku-5-5`, `claude-haiku-4-5-20251001`

File type is a second condition. Referencing an uploaded file by its `file_id` in a Messages API request works when the model supports that type of file. All current Claude models support images. For PDFs, and for other file types used with the code execution tool, confirm model support in the documentation of those features.